A warehouse planner asks Claude to open an ordinary inventory spreadsheet in OneDrive and is blocked. The help desk confirms that the file carries none of the labels the company blocks.

When Claude Desktop's local Microsoft 365 connector blocks content with no listed Microsoft Purview sensitivity label, the connector couldn't read the item's label. Once a `sensitivityLabels` list is set, the connector blocks any item it checks whose label it can't read, such as a password-encrypted file.

To find the reason, the help desk opens the connector's log, `mcp-server-office365-builtin.log`, in Claude Desktop's logs directory on the planner's device. For a file, they find the `read_blocked_by_sensitivity_label` line. For an email, the line is `mail_blocked_by_sensitivity_label`. The `code` in that line names the cause.